A developer at a credit union is prototyping a helper for loan questions. He worries about two things: answers based on stale interest rates, and having to resend a long conversation with every question.

The copilot-kit-ag-ui quickstart in the anthropics/claude-quickstarts repository handles both. It uses one Claude Managed Agent named `financial-assistant`, running on `claude-fable-5` with the built-in toolset of bash, files and web search. With those tools the agent can pull current rates and run real calculations in its own workspace.

Anthropic hosts the agent loop and the container. Managed Agents sessions keep the conversation state server-side, so each run sends only the newest user message. He should also check his account: the demo needs the Managed Agents beta and an org with 30-day data retention, because `claude-fable-5` is not available under zero data retention.